**Worked example: one launch request in the new Claude Projects**

Anthropic illustrates the new Claude Projects, in beta on Team and Enterprise plans, with a case in which "Claude replies to one launch ask by starting three threads in a project." The walkthrough below follows a case of that shape from setup to follow-up. A thread is one of the parts into which Claude splits related work.

**Before the request.** An Owner of the organization has turned the feature on. The control for this sits in Organization settings > Projects.

**Setting instructions.** The person running the launch writes the project's instructions. This happens a single time, because each thread in the project starts with those instructions.

**Making the request.** The person sends Claude the related launch work in one conversation.

**Splitting the work.** Claude breaks the request into threads, three of them in this example. The first, second, and third threads all begin with the instructions written earlier for the project.

**Running the threads.** Claude runs the three threads in parallel.

**Asking for input.** If part of the launch work needs something from the person, Claude tells them what needs their input.

The roles in the example divide as follows. The Owner enables Projects for the organization. The person running the launch sets instructions once and sends the work in one conversation. Claude splits that work into threads, runs them in parallel, and reports where input is needed.